**Before spending a day on a missing tool**

The agent that plans routes for a fleet of food trucks has lost one of its tools. The team runs everything on its own infrastructure, hasn't updated in a while, and is about to start a deep investigation. A partner company has also asked how to get the same setup.

Troubleshooting self-hosted Claude Managed Agents begins with confirming that the deployment runs the latest release. The exception is a deployment that is partway through an upgrade or a rollback, where that check doesn't come first.

As for the partner, access to self-hosted Claude Managed Agents is requested from the Anthropic account team. Someone who belongs to a Claude Console organization that already has access signs in to the Claude Console and switches to that organization.